**Q: I'm not technical and I'm bad at writing prompts. How do I talk to Claude Duet, and will I have to re-explain everything each time?**

You message Claude Duet in its app by text or by voice, and Anthropic says that no prompts or setup are needed. It suggests messaging the agent like a teammate you trust. Your history stays in a single thread, and Claude Duet remembers what you said before. When it finishes something, it hands back the completed work, such as a doc, a sheet or a deck, for you to review. Claude Duet is Anthropic's proactive agent and is currently a research preview.